**A repeating audit on your own scheduler**

Suppose a team wants its dependencies audited regularly, or its docs swept for staleness, with each pass aware of what the last one found. Suppose also that the team wants to keep the scheduler and the review environment in its own hands. The work then splits in two: the team runs the schedule, while read tools, permission rules and resumable sessions come from Claude Code. That arrangement is the one described by the Claude Cookbook recipe "Build a scheduled repository reviewer", which uses the Claude Agent SDK in Python.